`tool_use`, as a `stop_reason` in the Claude Messages API, means that Claude paused its output because it is calling a tool. The application's job is to execute that tool and send the result back. The response may also hold a server tool call with no result block yet; that call completes in a later response. When a request enables Resumable Messages (beta), the Resumable Messages procedure replaces these steps.